**Can a model list tell me if sandboxed code may invoke my other tools?**

*I want to know two things about each Claude model: does it take the code execution tool at all, and can code call the rest of the tools I send? One field or two?*

Two fields, both in the Models API responses from `GET /v1/models` and `GET /v1/models/{model_id}`. As of October 6, 2026, they split like this:

- `capabilities.server_tools.code_execution` reported whether the model accepts the code execution tool.
- `capabilities.code_execution`, the top-level field, reported whether code can call the other tools in your request.

The names are close, so check the path. For the question of whether the tool is accepted, read the one nested under `server_tools`.